**`anthropic-beta` and `block_binding` can be lost in transit**

The `anthropic-beta` header and the `block_binding` field both have to reach the Claude API when preserved thinking is being tested. This check, found on models like Claude Sonnet 5.5, compares each `thinking` block with the conversation sent before it. A gateway or proxy sitting between the application's harness and the API may drop either item, and the check then does not run for the request. The self-test of the Python probe `drop_block_probe.py` should accordingly follow the same path that production uses.